**Q: I assumed Tabnine went with Claude mainly because it wrote the best code. Was coding quality what decided it?**

Coding quality counted, but security was the deciding factor. Anthropic's case study on Tabnine, the AI coding assistant, says that it was Claude's security posture that "sealed the deal." Tabnine applies strict criteria around safeguarding customer data when it evaluates large language models (LLMs), and the case study calls this a must for Tabnine's users in regulated industries and the EU. Performance had already made a good impression: the team liked Claude 3.5 Sonnet's code explanations and its accuracy in code completion. Access to Claude in Amazon Bedrock was also key to the choice.